# Design note: what allowing a host or a key can and can't change behind the self-hosted Agent Proxy

Operators of the self-hosted Agent Proxy control much of what Claude Code sessions reach through bundles, which are sets of allowed domains and credentials that apply to sessions. When planning a workload, separate the refusals that a bundle edit resolves from those that it doesn't.

A bundle edit can resolve a 403 whose body starts with `request blocked: no rule allows host`. One cause is that the host isn't allowed in any bundle that applies to the session. Allow the host only if sessions should reach it, and check where the bundle applies.

A bundle edit can't resolve `this host is served by a built-in integration`. The proxy refuses that host for the session regardless of bundle changes. When the host is `github.com`, check the Anthropic-managed git requirements. Contact your Anthropic account team if sessions still need the host.

Allowing another organization's API key has a limit too. A program in a session that calls the Claude API with its own key and uses web fetch, URL sources, or MCP servers can get a 400 starting with `Requests sent from a sandbox with restricted network access`. Those features stay unavailable after the key's organization is allowed, so plan to run such a program outside the session.

Built-in session tools can also be refused, and the refusal comes from Anthropic. The sign is an error with both `nothing was done` and `behind your organization's agent proxy`, as when Claude tries to start a session in an Anthropic-hosted environment. A workflow that needs a session in another environment needs a person to start it at claude.ai/code.